The SDK Selection Guardrail is step 8 of the Meeting SDK 5-Minute Preflight Runbook, found in the partner-built Zoom plugin in Anthropic's knowledge-work-plugins repository. It separates two Zoom SDKs by purpose. The Zoom Meeting SDK is the one to use when embedding Zoom meeting experiences, and the Zoom Video SDK is the one to use when building a fully custom video UX.